**Duration of `max_retries=10` in the sample async client**

`max_retries=10` tells the Anthropic Python client to retry a failed request up to 10 times, where the SDK's default is 2:

```python
client = anthropic.Anthropic(max_retries=10)
```

The sample async tool loop for the Claude Messages API uses this setting so that a short API overload doesn't end the loop while a slow tool call runs. All 10 retries together usually take under a minute. They last longer when the API says how long to wait.